An investment committee member doubts a per-share valuation and asks two things: what inputs produced it, and how much it moves if those inputs change. Task 5 (Report Assembly) of the initiating-coverage skill, from the equity-research plugin in Anthropic's anthropics/financial-services repository, puts both into the report. Claude is told to extract them from Task 3's tabs in `[Company]_Financial_Model_[Date].xlsx`. The DCF (discounted cash flow) Assumptions table comes from the `DCF` tab: columns A-C, which hold Assumption, Value and Source, for the first 20 rows. The DCF Sensitivity Matrix comes in full from the `Sensitivity Analysis` tab. Its row headers are WACC (weighted average cost of capital) values, and its column headers are terminal growth rates, so the member can read across the combinations.